Prompt-size checks set at 1M tokens and output caps set at 128K tokens stay valid through any change of current Opus version on the Claude API. Crossing from the 4-series to the 5-series makes no difference to either number, and neither does moving back. The limits are the same for Claude Opus 4.6, 4.7, 4.8, 5, 5.5 and 5.6, which are called as `claude-opus-4-6`, `claude-opus-4-7`, `claude-opus-4-8`, `claude-opus-5`, `claude-opus-5-5` and `claude-opus-5-6`.